**When Claude lists the open tabs, how can it tell which one is in front? And what if there are none?**

The active tab is labeled `(current)`. For `list_tabs` in the browser use tool (`browser_toolset_20260801`), your application returns a `browser_state` block and the Claude API turns it into text: the heading `Available tabs:`, then one line per tab, each indented two spaces. Only the tab you marked `"active": true` gets the suffix. Two tabs with the first one active render like this:

```text
Available tabs:
  • tab_id tab-1: "Documentation" (https://example.com/docs) (current)
  • tab_id tab-2: "Pricing" (https://example.com/pricing)
```

If the block's `tabs` array is empty, Claude receives `No tabs available` instead.